**Q: We're a Kubernetes shop. Is there an official package for running Claude Platform's MCP tunnel components, or do we wire up a pile of separate workloads ourselves?**

There is an official package. Anthropic publishes a Helm chart for MCP tunnels in an OCI registry:

```
oci://us-docker.pkg.dev/anthropic-public-registry/charts/mcp-tunnel
```

Installing it gives you the entire tunnel stack as a single Kubernetes Deployment, attached to a tunnel. That tunnel is either one the chart's setup hook creates for you or one you already created in the Claude Console.

Sort out access first. MCP tunnels on Claude Platform are in research preview, and you have to request access at claude.com/form/mcp-tunnels before you can try them.